A coding assistant is helping a pottery studio's developer set up a class-scheduling agent on her own server. It exported two variables in one step and listed agents in the next, but the local server's log shows no request at all. Each of the assistant's commands runs in a new shell.

The `ant` CLI reaches a self-hosted Claude Managed Agents server only when `ANTHROPIC_BASE_URL` and `ANTHROPIC_API_KEY` point there. Without them, `ant` calls the hosted service. Because this shell forgets variables between commands, both must be set again in every `ant` command. On the Docker Compose stack, from the `compose` directory:

```bash
ANTHROPIC_BASE_URL=http://127.0.0.1:8400 \
ANTHROPIC_API_KEY=$(grep '^CMA_SERVER__API_KEY=' .env | cut -d= -f2) \
ant beta:agents list
```

The key here is the server API key from `.env`, not the Claude API key that the server uses for model calls.